The `cold-start-interview` skill of Anthropic's `legal-clinic` plugin (anthropics/claude-for-legal on GitHub) explains why it limits setup to the supervising attorney. A law school clinic runs on a student practice rule that requires supervision by "a licensed attorney, solicitor, barrister, or other authorised legal professional in the clinic's jurisdiction." Decisions made at setup, namely the supervision model, consequential-action gating and ethics preconditions, are that attorney's call. Once the user confirms the role, Claude records it in the plugin config under `## Who's using this` as "Supervising attorney", with name and jurisdiction captured.